**Q: I assumed the credential helper script could emit a different header for each Code session in Claude Desktop on 3P. Is that how people tag individual sessions?**

No, that assumption doesn't hold. In Claude Desktop on 3P, the app's third-party mode, two mechanisms add headers to every model request: the `inferenceCustomHeaders` key and the `headers` field printed by the credential helper script set in `inferenceCredentialHelper`. The script is the right place for values that differ per user, but neither it nor `inferenceCustomHeaders` can give one chat, task, or Code session its own header value. For that level of granularity, use a tag in `usageTags`, which can give an individual chat, task, or Code session its own value.